Suppose you want Security posture activities and nothing else, starting from midnight UTC on October 20, 2026, with the earliest ones at the top. Three query parameters on the Compliance API Activity Feed express this. The start time goes in `created_at.gte`, oldest-first sorting comes from `order=asc`, and the type filter is `activity_types[]=org_security_control_attestation_updated`. With cURL and a Compliance Access Key, the call looks like this:

```bash
curl --fail-with-body -sS -G \
  "https://api.anthropic.com/v1/compliance/activities" \
  -H "x-api-key: $ANTHROPIC_COMPLIANCE_ACCESS_KEY" \
  -H "anthropic-version: 2026-10-21" \
  --data-urlencode "activity_types[]=org_security_control_attestation_updated" \
  --data-urlencode "created_at.gte=2026-10-20T00:00:00Z" \
  --data-urlencode "order=asc" \
  --data-urlencode "limit=5000"
```